With a conversation in a variable named `messages` and a system prompt in one named `system`, a TypeScript program already has most of what it needs to size a Claude API request that it plans to send. Adding the model ID completes the input. Those three values go to `client.messages.countTokens`, which returns the token count as `input_tokens`.

```typescript
const system = "You are a helpful coding assistant.";

const countResponse = await client.messages.countTokens({ model: "claude-opus-5-6", messages: messages, system: system });
```